**Q: I'm planning a paper-reading agent on Claude Managed Agents and want `limited` networking. The web tools run on Anthropic's side, so do I even need to list the sites in the environment?**

You do. Although `web_search` and `web_fetch` run on Anthropic's servers, the environment's `allowed_hosts` applies to them under `limited` networking. For a host that `allowed_hosts` does not match, `web_fetch` returns an error result and `web_search` omits that host's results.

An `allowed_hosts` with no hosts shuts out everything: the agent gets neither a page nor a search result from these tools. To read papers from `arxiv.org`, for example, `allowed_hosts` has to match that host. Be aware that a host added for the web tools is also open to the sandbox.